**Refactoring note: labeling tool calls and threads in a Claude Managed Agents log (Python)**

The first version of our log formatter matched only `agent.tool_use` and called every new thread a subagent. It dropped two kinds of tool call and mislabeled two kinds of thread. The replacement takes each Claude Managed Agents session event as a parsed JSON dictionary.

```python
TOOL_KIND = {
    "agent.tool_use": "built-in",
    "agent.mcp_tool_use": "mcp",
    "agent.custom_tool_use": "custom",
}

def label(event):
    kind = TOOL_KIND.get(event["type"])
    if kind:
        return (kind, event["evaluated_permission"], event.get("evaluation"))
    if event["type"] == "session.thread_created":
        run_id = event["workflow_run_id"]
        return ("thread", run_id or "no workflow run")
    return None
```

**Tool kinds.** `agent.tool_use` covers only the built-in tools of `agent_toolset_20260401`, with results in `agent.tool_result`. MCP tools use `agent.mcp_tool_use` and `agent.mcp_tool_result`. Custom tools use `agent.custom_tool_use`, and their results are the `user.custom_tool_result` events that our own client sends.

**Permission fields.** For built-in and MCP calls, `evaluated_permission` is `allow`, `ask` or `deny`. The `evaluation` field is usually present on those two event types but not always, which is why the code reads it with `.get`. For a custom call, the logged `evaluated_permission` is the same value our tool runner checks to decide whether to run the call and send a result.

**Thread origin.** `session.thread_created` fires in three situations: a subagent thread is spawned in a multiagent session, an advisor consultation starts, or a workflow run creates a thread. Only the last has a non-null `workflow_run_id`, which is the run's id. The function above does not yet separate the other two. An advisor consultation is recognizable by the thread name `anthropic.advisor`.